The ICD-10-CM Coding Skill does all of its diagnosis code lookup through the ICD-10 Codes connector that comes bundled with the Claude for Healthcare plugin. The connector provides three tools for this: `search_codes`, `lookup_code` and `validate_code`. The skill itself requests no shell access and no network access.